**Q: My understanding is that Supermetrics plus Claude only reads campaign data. Can it change anything?**

It can change things. Anthropic's case study on Supermetrics notes that most data platforms stop at reading campaign data, but Supermetrics also built write actions into its Claude connector, meaning operations that modify the ad accounts. By having a conversation with Claude, marketers can create and edit campaigns on six platforms: Google Ads, Meta, Microsoft Advertising, TikTok, LinkedIn and Snapchat. One condition applies to all of this, which is that a human has to approve before anything goes live.